When something misbehaves in a Claude Code session and you want Claude to investigate from the session's own debug log, run the `/debug` skill, adding a description of the issue if you want a narrower analysis. Timing matters here. Claude Code records no debug log by default, so events before you ran the skill are not captured. To have logging on from the beginning, launch Claude Code with the flag instead:

```
claude --debug
```